Ingrid's company allows a file-hosting domain for Claude everywhere in Slack, but she wants it off limits in `#interns`. She wonders whether blocking it in one channel can outrank the company-wide permission.

It can. In Claude Tag, when a domain block and an allow for the same domain both apply to a channel, their scopes decide: channel is narrowest, then workspace, then **Slack**. Agent Proxy, which blocks or forwards the requests it receives, blocks those the block covers when:

- the allow, by a domain entry or a connector, is at the same scope as the block;
- the block is at a narrower scope than the allow, as in Ingrid's case;
- the domain is allowed only by the environment's network access setting.

In an Anthropic-hosted environment, a block doesn't apply to pages Claude opens with its built-in fetch tool; those follow the environment's network access setting.